Aisha oversees four Go services at a publishing house, each pinned to a different client version. Teams keep asking for models that their pinned library doesn't list, so she wants a record of when each one arrived.

In the Anthropic Go SDK (anthropic-sdk-go), these models were added as follows:

- `claude-opus-4-1-20250805`: version 1.7.0 (2025-08-05)
- Claude Sonnet 4.5: version 1.13.0 (2025-09-29)
- `claude-sonnet-4-6`: version 1.23.0 (2026-02-17)
- `claude-mythos-preview`: version 1.31.0 (2026-04-07)

A team on 1.20.0 that wants `claude-sonnet-4-6`, for example, should upgrade to 1.23.0 or later. Aisha also notes two cautions. Version 1.7.0 removed older deprecated models, so a service upgrading across that release should check which models its code references. And version 1.47.0 (2026-06-05) later marked Claude Opus 4.1 as deprecated.